A fitness-coaching app generates weekly workout plans with `claude-opus-4-5-20251101` on the Claude API. The developer's plan is to swap the model name the night before it shuts off and see what happens.

That model is deprecated, meaning it still works but has a retirement date, January 22, 2027. All usage of a deprecated model should move to its recommended replacement or another active model before the retirement date, because requests fail afterward. Here the recommended replacements are `claude-opus-5-6` or, for organizations that can't meet that model's data retention requirement, `claude-opus-5-5`.

Anthropic's best practices give the order of work:

1. Check the documentation regularly for deprecation updates.
2. Test the app thoroughly with the newer model well before the retirement date, which measures how it performs on real workout-plan tasks.
3. Update the code to the replacement as soon as possible.
4. Contact the support team for help with migration.